The Claude Managed Agents advisor lets an executor model, which carries out the task, consult another model along the way, and it stops paying off when the consult fires on most tasks. On the Chartography chart-reading benchmark (August 30, 2026), a low-effort Claude Opus 5 executor consulted a Claude Fable 5.1 advisor on 88% of tasks and averaged 65.0 at $0.47 USD a chart. Claude Fable 5.1 alone at `medium` scored 67.5, equal within run-to-run noise, and the pairing cost about 1.8 times as much per task.